**Using Amazon Bedrock? Don't begin at the portal address**

Teams that use Amazon Bedrock start in AWS when they go to accept the **Platform Zero Data Retention terms**, the terms tied to offering zero data retention (ZDR) to their customers. An admin whose organization is on the Claude API without Bedrock takes the direct route: sign in, then select the organization, at https://portal.anthropic.com/programs/platform-terms. That address belongs to Anthropic's Verification Portal, whose entry point depends on the organization's location.